`stream.get_final_message()` returns a completed message from one of the streams that a streaming tool runner yields in the Anthropic Python SDK. When `client.beta.messages.tool_runner` is created with `stream=True` and a driver for Claude's beta browser toolset in `tools`, iterating the runner gives you streams, and this method reads the finished message from each. The TypeScript SDK equivalent is `await stream.finalMessage()`.

```python
for stream in runner:
    print(stream.get_final_message())
```